**Skillfully: hiring time and cost savings**

Skillfully's Claude-powered platform, which evaluates job candidates through AI simulations of workplace scenarios, helped employers shorten and cheapen their hiring, according to Anthropic's case study of the company. On average, employers realized a 50% reduction in hiring cycle time and a 70% decrease in the total cost to hire. Both numbers are averages across employers as stated in the case study, not guarantees for any single employer.